**The 3rd-party platform option at the Claude Code login prompt**

**3rd-party platform** is a choice at the Claude Code login prompt that launches an interactive setup wizard for Amazon Bedrock and Google Cloud's Agent Platform. It is an alternative to the general method for cloud providers, which is to set the required environment variables before running `claude`. That environment variable method applies to Amazon Bedrock, Google Cloud's Agent Platform and Microsoft Foundry.